**Bulk-deleting Cloud Storage objects from Claude Tag**

Deleting several objects in one request through a regional endpoint requires the bucket name in the path: `POST https://storage.us-central1.rep.googleapis.com/BUCKET_NAME?delete`. A bucket called `upload`, `download`, or `resumable` needs its own host instead, for example `POST https://upload.storage.googleapis.com/?delete`. Either host must fall under the connection's **Allowed hosts**. These forms avoid a `POST` whose entire path is `/`, `/upload`, `/download`, or `/resumable` on a Google API host besides `BUCKET_NAME.storage.googleapis.com`. Claude Tag's federated Google Cloud identities refuse such requests (current behavior, may change) under **Block requests that mint new credentials**.